**Which model and token limit for the answer step in the cookbook's re-ranking RAG example? Is there a system prompt?**

The model is `claude-haiku-5-5`, `max_tokens` is 2500, and the call passes no system prompt. In Level 3 (re-ranking) of the Claude Cookbook's "Retrieval augmented generation" guide, published July 2024, the query, the retrieved documents and the instructions are all assembled into one string, `prompt`, and sent as a single user message with the `anthropic` Python library:

```python
response = client.messages.create(
    model="claude-haiku-5-5",
    max_tokens=2500,
    messages=[{"role": "user", "content": prompt}],
)
```

The metrics printed in the guide come from a recorded run that used Claude 3 Haiku for generation and Claude 3.5 Sonnet as the judge, so expect different absolute values when you run the code on current models.